After getting a generated website for his guitar lessons, a music teacher has two questions. Can it use a web address that matches his studio's name, and how does he change the layout afterwards?

The listing for the Wix plugin in the Claude marketplace answers both. It says users can connect a custom domain to their site and manage everything in one place. For changes, it names two routes. The teacher can edit the site with his AI agent by asking for what he wants. He can also open the Wix Harmony editor, which according to Wix offers more AI tools along with drag and drop. He might ask the agent to reword his lesson descriptions, and go into Wix Harmony when he prefers to move things around by hand.